**Q: Which part of the Zoom plugin's RTMS bot example deals with connections that drop in the middle of a meeting?**

A JavaScript class named `ResilientRTMSConnection` does. It appears in the RTMS (Real-Time Media Streams) bot example of the Zoom plugin, found at `partner-built/zoom-plugin` in Anthropic's knowledge-work-plugins GitHub repository. An RTMS bot uses two WebSockets, one for signaling and one for media, and the class holds both as `signalingWs` and `mediaWs`. It also keeps a `reconnectionAttempt` counter, which starts at 0. The constructor takes `rtmsInfo` and `config`:

```javascript
class ResilientRTMSConnection {
    constructor(rtmsInfo, config) {
        this.rtmsInfo = rtmsInfo;
        this.config = config;
        this.reconnectionAttempt = 0;
        this.signalingWs = null;
        this.mediaWs = null;
    }
    // ...
}
```

Both sockets stay `null` until the class's `connect()` method opens them.